Partway through researching a vintage camera, a collector tells a price-guide assistant to stop reading one marketplace whose listings are inflated. Starting over in a new conversation would be the developer's fallback.

A restart isn't needed with Claude Managed Agents (beta). Domain filters are per-tool web settings, held as `allowed_domains` and `blocked_domains` within the session's `agent.tools`, and they can be updated mid-session. The session has to be `idle` with no workflow run open. The developer adds the marketplace to `blocked_domains`, or narrows `allowed_domains`, and sends the updated `tools` array. Since that array fully replaces the old one, it should be fetched with `GET`, edited and sent back whole with `POST`. The revised lists hold for the rest of that collector's session. They do not carry over to the underlying agent.